Partway through a Claude Code session in the terminal, you may prefer to inspect the changes as visual diffs. The Desktop app offers that view, and the session you already have can be continued there. As long as your platform and sign-in are supported, you make the move by running the following command inside the terminal session:

```
/desktop
```